The Synthflow connector, found in the Claude marketplace, has tools for the phone numbers, phone books and contacts in a Synthflow workspace. Synthflow is a service for AI voice agents that make and take phone calls. The listed tools in this area include:

```
attach_phone_numbers_to_agent_pooling
detach_phone_number_from_agent_pooling
create_phone_book
delete_phone_book
create_contact
```

The attach tool's name uses the plural "phone_numbers", while the detach tool's name uses the singular "phone_number".